Everything is prepared at a landscaping software vendor: nodes reserved, RuntimeClass applied, and `cma-values.yaml`, the sandbox values file, pointing at `runc`, the standard container runtime. The developer now needs the command that puts the change into effect for self-hosted Claude Managed Agents.

It is a Helm command, run from the top directory of the archive that matches the server's release:

```bash
helm upgrade cma kubernetes/chart --namespace cma -f cma-values.yaml --wait
```

A first install uses `install` in place of `upgrade`. Timing matters if the vendor has an existing install on Amazon EKS, because there the command removes the `gvisor` class. The developer should hold off until the sessions using that class are no longer needed. Once sandboxes run under `runc`, agents' commands share the node's kernel, and a kernel flaw can give an agent control of the node and its pods.